**Holding a connection open is awkward in our architecture. With async tools in Claude Managed Agents, is there an alternative to streaming for finding tool calls, or is a webhook enough?**

A webhook alone isn't enough, but there is an alternative to streaming. Async tools in Claude Managed Agents (beta) let the agent keep working during tool calls, so the session stays `running` while other work continues. An idle event or a webhook for a given call might never come.

You have two ways to find calls. The first is to keep an event stream open and act on each call's event. The second is to list events, and to include sessions that are `running` when you do. Whichever you choose, run each call only once.